A startup CTO is planning to move a large codebase to a new language. He has standard API limits and asks whether that rules the project out or only changes the schedule.

The README of Anthropic's Claude Code Migration Kit, a starter kit for large-scale language migrations with Claude Code, warns that a production-scale port can consume billions of input tokens inside two weeks. On limits it says: "The process works at any rate limit — the calendar doesn't."

His limits therefore do not block the migration. At standard API limits, the README tells him to expect the same steps across a longer wall clock, meaning more elapsed time. He can keep the six-step process as written and allow a longer timeline. For the budget, the README advises multiplying units of work by a per-unit estimate.